An operations lead at a furniture workshop, Gareth, had Claude build a production tracker as a spreadsheet. His crew does its daily planning in monday.com, though, and he wants to know whether the work he started has to stay inside Claude.

It does not. With Claude Sheets, which Anthropic made available in beta on November 10, 2026, a user can carry on the work in other tools. Anthropic names four of them: Airtable, Asana, monday.com and Smartsheet. The list is introduced with the word "including," so these four are named examples.

Gareth can therefore start the tracker in Claude Sheets and continue in monday.com. Had he needed all of Excel instead, Anthropic's suggested options were to export the sheet to .xlsx or CSV or to use Claude for Excel.